**Sent my first test message after hooking up an EFS bucket and got HTTP 503 back. Should I redo the attach?**

Look at the error code first. On Claude Platform, while you're confirming customer-owned storage for Enterprise Frontier Safeguards (EFS, in beta), Messages API requests to the workspace can return a 503 error with the code `storage_not_ready`. For that code, the response is to try the request again in a minute.

Keep the retries to test requests with no sensitive data, sent with a credential for that workspace. Once they go through, list `slab/` in your bucket to confirm that Sealed Safety Data, the data that customer-owned storage keeps in your cloud account, is arriving.